**Deprecated Windows path for `managed-settings.json`**

`C:\ProgramData\ClaudeCode\managed-settings.json` was deprecated as the Windows managed settings path in Claude Code 2.1.2, released on January 9, 2026. Administrators were told to migrate to a replacement location under Program Files. The file name, `managed-settings.json`, and the `ClaudeCode` folder name stayed the same; only the parent directory differed.

```
Deprecated:  C:\ProgramData\ClaudeCode\managed-settings.json
Migrate to:  C:\Program Files\ClaudeCode\managed-settings.json
```